A game studio's tools programmer gets his agent running, but every attempt to post the answer into chat is rejected with `invalid_auth`. The token he copied starts with `xapp-`.

He took the wrong one of Slack's two tokens, a mix-up that Anthropic's Slack × Claude Managed Agents quickstart (`managed-agents/slack` in claude-quickstarts) flags. The `xapp-` token is the App-Level Token, found under Basic Information → App-Level Tokens, and it serves only the Socket Mode WebSocket. Calling `chat.postMessage` with it fails with `invalid_auth`.

What `chat.postMessage` needs is the Bot User OAuth Token, prefix `xoxb-`, shown on the OAuth & Permissions page. If it isn't there yet, he has to add at least one bot scope and click Install/Reinstall to Workspace, because the token exists only after both steps.